A director of research is skeptical of forecasts that rest on a single company-wide growth rate and asks how deep a generated report's reasoning is meant to go. Task 5 (Report Assembly) of the initiating-coverage skill, part of the equity-research plugin in Anthropic's anthropics/financial-services repository, marks the Projection Assumptions section as critical. The skill says this section "separates amateur from professional analysis." Claude is told to write 2,000-3,000 words and meet three requirements. The section must go product-by-product, with 8-12 points per product. It must go region-by-region, with 6-8 points per region. It must also include assumptions for margin, opex (operating expenses), capex (capital expenditures) and working capital. In the writing order, it comes second among the quantitative sections, after Financial Analysis.